**Q: Why does the QuickDesign skill keep stopping to check with me? What do the pauses actually save?**

The QuickDesign skill, in the anthropics/claude-plugins-community repository, justifies its pauses with a cost-asymmetry summary.

- The plan summary shown at Gate 1, before any generation, costs 0. Catching a wrong duration or resolution there saves 100%.
- A banana edit (a Nano Banana image edit used as a video reference) costs 12-48 credits. Catching wrong framing or composition at that point saves 50× downstream.
- A Seedance R2V (reference-to-video) run costs 400-600 credits. If it is wrong, the credits are already burnt and it must be re-run, which costs 2x the original.

By the skill's figures, the steps where it pauses are the cheap ones, and the video render is the expensive one.